**Which scopes Claude Code requests when none are pinned**

Whether Claude Code requests an authorization server's `scopes_supported` list depends on how the metadata was obtained. If the metadata came from automatic discovery, the full catalog is not requested, and the scope set is left to the MCP (Model Context Protocol) server. If it came from a URL that you configured in `authServerMetadataUrl`, its `scopes_supported` entries become the requested scopes. Both outcomes describe a server config with no pinned scopes, which means that `oauth.scopes` is not set.